**Making an organization's Claude sign-ins expire sooner**

An admin who wants sign-ins to end sooner, including those that Claude Desktop makes for Claude Code on SSH remote machines, can cap the length of new ones. A sign-in that already exists may still run for its full length, and ending it takes signing the member out. The cap also leaves the separate sign-in of Desktop's **Code** tab unchanged. To set it, open **Organization settings > Organization and access** at claude.ai and, under **Security**, set **Shortened session length**.